Weeks of back-and-forth on a grant proposal sit in one session, and the nonprofit's writer fears it is gone. Since the server was rolled back to 0.16.x, every turn in that session fails with `model_request_failed_error`.

This failure is recoverable. Self-hosted Claude Managed Agents releases 0.16.x and earlier can't always continue a session that the newer release served, but a session that hits `model_request_failed_error` on every turn can continue after the next upgrade. The text of the error depends on where model requests go:

* On the Claude API: `The block is bound to a different conversation`
* On other providers: `the model request failed with status 400`

Until the upgrade, the writer works in a new session. A session that fails with `unknown_error` is a different case, because it has ended and can't continue.